# Troubleshooting: Claude Desktop rejects a jump host

**Symptom.** A user who signs in with a Claude account starts an SSH session, which runs Claude Code on a remote machine, in Claude Desktop v3.1623.0 or later. The session fails, and its error details read:

```text
SSH host "bastion.example.com" is not allowed by your organization's managed settings. It is a jump host on the way to "devbox".
```

**Cause.** The `sshHostAllowlist` key in Claude Code's managed settings holds hostname patterns. Desktop won't connect to a host unless the `hostname` that `ssh -G` prints for it matches one of them, and the same requirement applies to the jump hosts that Desktop checks. Here the jump host matches nothing.

**Before changing the list.** An entry can't be marked for jump-host use only. Users can also start a session on any listed host, so add only jump hosts where sessions are acceptable.

**Fix.**

1. Take the hostname shown as `SSH host` in the error.
2. Add it to `sshHostAllowlist` in every managed source where you set a list:

   ```json
   {
     "sshHostAllowlist": ["*.devboxes.example.com", "bastion.example.com"]
   }
   ```

   This list allows `devboxes.example.com`, its subdomains and `bastion.example.com`.
3. Have users quit and reopen Desktop.

**If it fails again.** The error names one missing jump host at a time, so repeat the steps for the next hostname.

**Server-managed settings.** Organizations that deliver them should keep the list both there and on each computer. With the list only in server-managed settings, Desktop can allow any host while it lacks the organization's settings.